An `mcp_oauth` vault credential in Claude Managed Agents (beta) starts with OAuth access and refresh tokens that you supply. How you obtain those first tokens depends on the MCP server, so consult that server's documentation. After you store them in the credential, Anthropic takes over and auto-refreshes through the URL given in `refresh.token_endpoint`.